Support workflow integration for a Claude chatbot has two steps. Step one is an API wrapper: a simple layer around the chatbot code, which can be an HTTP service built with Flask or FastAPI, for example. Step two is a web interface, meaning a user-friendly web UI for interacting with the Claude-powered agent. The wrapper is there because a real-time support chatbot requires an API service.